**Letting Anthropic call your server**

Suppose a backend has no wish to keep a stream open or to run a poll loop, but still has to react when a Claude Managed Agents session moves from one state to another. It can register an HTTPS endpoint in the Console and receive a POST from Anthropic for session state transitions. The body contains nothing beyond IDs and carries an HMAC signature. This mechanism, the third alongside streaming and polling, is webhooks.